Predicting where an input will sit inside a Claude Managed Agents sandbox takes one step: start with `/mnt/session/uploads/` and add the location requested for the file. A request for `/orders.json` yields `/mnt/session/uploads/orders.json`, and a request for `/data.csv` yields `/mnt/session/uploads/data.csv`. Every requested location is rooted under that uploads directory. The field that carries the request is `mount_path`, set on a file entry in the `resources` array at session creation. Claude Managed Agents is in beta.